Oksana's inventory agent runs its MCP (Model Context Protocol) servers inside her own Node process, using the TypeScript Agent SDK. She has captured those servers' handshake results and wants to know whether a given Claude Code build will accept them when a session is initialized.

The capability named `sdk_mcp_manifests` answers that question. It means the `initialize` control request accepts `sdkMcpServerManifests`, which are MCP handshake results captured from the application's in-process SDK MCP servers. Claude Code advertises the capability in v2.1.286 or later.

It appears in the `capabilities` array of `SDKSystemMessage`, the system message with `subtype: "init"`, which lists the protocol behaviors the CLI implements:

```typescript
if (message.type === "system" && message.subtype === "init") {
  console.log(message.capabilities?.includes("sdk_mcp_manifests") ?? false);
}
```

Checking for this name spares Oksana from comparing `claude_code_version` strings across her deployments.